**`client.Organization.APIKeys` in the Anthropic Go SDK**

`client.Organization.APIKeys` is the group of Anthropic Go SDK (anthropic-sdk-go) methods for an organization's API keys. It holds three methods and includes neither New nor Delete. `Get` calls GET /v1/organizations/api_keys/{api_key_id}. `Update` calls POST on that same path with an `anthropic.OrganizationAPIKeyUpdateParams` body. `List` calls GET /v1/organizations/api_keys with an `anthropic.OrganizationAPIKeyListParams` query. Both `Get` and `Update` return `*anthropic.APIKey`.

```go
// apiKeyID is a string
// body:  anthropic.OrganizationAPIKeyUpdateParams
// query: anthropic.OrganizationAPIKeyListParams
key, err := client.Organization.APIKeys.Get(ctx, apiKeyID)
updated, err := client.Organization.APIKeys.Update(ctx, apiKeyID, body)
page, err := client.Organization.APIKeys.List(ctx, query)
```